`deletion_protection` blocks replacements in the Anthropic Terraform provider at one of two stages. A replacement caused by a configuration change makes the plan fail. A replacement forced through `-replace`, `replace_triggered_by`, or a tainted resource is not announced to the provider by Terraform, so the plan may finish without errors and the apply then fails. That second case carries a risk: resources depending on the protected one can be destroyed before the apply stops. Turn protection off before forcing a replacement.